The owner of a 3D-printing shop wants an agent that tidies model files, reorders the print queue, checks disk space and handles whatever else comes up. His developer isn't sure whether to write one tool per chore before launch.

For an agent on the Claude API, the rule of thumb is to start with a bash tool, which lets Claude issue shell commands and so covers the widest range of actions. The developer's harness, the code that handles Claude's tool calls, runs them.

An action earns its own dedicated tool later, when the harness needs to gate, render, audit or parallelize it. If clearing the queue should wait for the owner's confirmation, that single action becomes a tool with typed arguments. Renaming files and checking disk space can stay in bash.